An old Amazon S3 bucket called `brewlab-archive` still exists in a craft brewery software vendor's AWS account. A developer likes the name and wants to give it to Anthropic, then let the downloaded setup file build everything.

That combination doesn't fit customer-owned storage, the Enterprise Frontier Safeguards (EFS, in beta) feature that keeps a workspace's Sealed Safety Data in your own cloud bucket. When the setup file from the Claude Console is what creates the bucket, the `bucket_name` registered through the Admin API must differ from the name of any bucket you already own. The Console fills in the file from the registered details, so the choice is made at registration. The developer picks an unused name such as `brewlab-claude-retention`, and checks that it is globally unique, 3 to 63 characters, and limited to lowercase letters, digits and hyphens.